**`docker compose logs tunnel-client` as a post-change check**

`docker compose logs tunnel-client` prints the tunnel client's log for a Claude Enterprise MCP tunnel on Docker Compose, and it is the check to run after the containers are recreated and the proxy's log has been reviewed. Passing takes two things: `relay authenticated` appears, and no `at capacity` line does. Any other result points to a problem whose cause should be looked up in "Tunnel client errors".

```bash
docker compose logs tunnel-client
```